**Q: Impatient question: can I jump two Claude tiers down at once and see if anything breaks?**

Move one notch at a time instead, and earn the first notch. Begin by sweeping effort on the Claude model you already run, testing each level against your eval (your set of scored test cases). A step down to a cheaper tier is justified only if `low` effort passes.

When it does, drop exactly one tier. Confirm which parameters and effort levels that tier supports, reset effort to its default, and sweep down again from there, checking every notch against the eval.

The process has a floor. When no cheaper tier remains, the model-selection lever is exhausted, and the right report is to say so instead of inventing another step.